`toolDetails` is a content capture category for Cowork's OpenTelemetry export on Team and Enterprise plans. It covers the arguments a tool was called with, in the `tool_input` and `tool_parameters` attributes; examples include shell commands, file paths, URLs, and search patterns. Two other attributes fall under it as well. One is `error` on the tool result event, holding the text of a failed tool's error message. The other is `classifier_category` on the tool decision event, holding the classifier's rule name.